An IT administrator at a logistics company has reviewed a file-sharing integration and decided staff should not use it with Claude. No employee has asked for it yet, and she would rather settle the matter before the first request arrives.

The Set Connector Request Block endpoint of the Claude API handles this. It blocks one directory connector, meaning a connector listed in the connector directory, for the whole organization, whether or not any member has asked for it:

```
POST /v1/organizations/connector_request_blocks/{directory_connector_id}
```

She supplies the connector's directory ID, an Admin API key with the `write:connector_requests` scope, and the header `anthropic-beta: ce-connectors-2026-09-16`. Each call covers a single connector, and the directory must list it and show it to her organization. The endpoint is part of the Connectors API, which is in beta for Claude Enterprise organizations only, excluding those with HIPAA readiness enabled.